**Q: Got an email titled `Security alert: new trusted device added to your Claude account`. What triggered it, and should I do anything?**

That email goes out when a device enrolls in Trusted Devices, the setting that requires a verified device for Claude Code Remote Control and for Computer access in Cowork. It can arrive without any enrollment prompt, since Claude Desktop and the mobile apps can enroll at sign-in.

If the sign-in wasn't yours, revoke the device: choose **Log out of all devices** at claude.ai/settings/account, sign in again, and remove it from **Trusted devices** if it's still listed.

Not every enrollment sends the email. Some browsers with a device-bound sign-in, which ties the sign-in to a key stored on the computer, don't trigger it.